**`scim2:admin`**

`scim2:admin` is the one OAuth scope that covers every Zoom SCIM endpoint listed in the granular scopes reference of the partner-built Zoom plugin for Claude, kept in anthropics/knowledge-work-plugins. On the Group side it applies to creating, listing, getting, updating and deleting a group. On the User side it applies to creating, listing, getting, updating, deactivating and deleting a user. The reference shows no separate read, write or delete scopes for these endpoints.